**How close is Google Cloud's model coverage for keep-tail compaction to what the Claude API offers?**

It is one model short: Claude Mythos Preview is missing. Keep-tail compaction, the Messages API beta (`compact-2026-09-04`) that summarizes older turns and resends recent ones word for word, supports seventeen models on Claude Models on Google Cloud (Google managed). Microsoft Foundry (hosted on Anthropic) has the identical list:

- Claude Fable 5.2, 5.1 and 5
- Claude Mythos 5.2, 5.1 and 5
- Claude Opus 5.6, 5.5, 5, 4.8, 4.7 and 4.6
- Claude Sonnet 5.6, 5.5, 5 and 4.6
- Claude Haiku 5.5

Microsoft Foundry hosted on Azure is a different case, with only seven supported models.